The "/ MTok" suffix on Claude Platform model rates means "per million tokens." A rate written as $5 / MTok charges $5 for each million tokens, so Claude Opus 4.8, whose base input rate is $5 / MTok, bills $5 for a million base input tokens. Every price on Anthropic's Claude Platform pricing page is in USD. For the most current figures, Anthropic points developers to the Claude pricing page at claude.com/pricing.